**Q: How can I tell if Claude Code is pointed at our gateway?**

Run `/status` inside a Claude Code session. The menu opens on the **Status** tab, and the line to find is `Anthropic base URL`. Claude Code prints that line only when a gateway address has been set, so its absence tells you that Claude Code is not directed at your organization's LLM gateway, the proxy between Claude Code and the model provider. In that case, get the base URL from your gateway team and set it yourself, along with your gateway credential. In Bash or Zsh the address looks like this:

```bash
export ANTHROPIC_BASE_URL=https://llm-gateway.example.com
```

Substitute the address your team gave you.